# How to create a Message Batch on the Claude API with curl

A Message Batch is a set of Messages API requests submitted together. Processing begins immediately and can take up to 24 hours.

**1. Build the body.** It contains a `requests` array. Every entry pairs a `custom_id`, an ID you choose that is unique within the batch, with a `params` object of Messages API parameters such as `model`, `max_tokens` and `messages`.

**2. Send it.** Post to `/v1/messages/batches` with your API key as a bearer token:

```bash
curl https://api.anthropic.com/v1/messages/batches \
    -H 'Content-Type: application/json' \
    -H 'anthropic-version: 2026-10-21' \
    -H "Authorization: Bearer $ANTHROPIC_API_KEY" \
    -d '{
          "requests": [
            {
              "custom_id": "my-custom-id-1",
              "params": {
                "max_tokens": 1024,
                "messages": [
                  {"content": "Hello, world", "role": "user"}
                ],
                "model": "claude-opus-5-5"
              }
            }
          ]
        }'
```

The examples for Claude Platform on AWS and Google Cloud (Anthropic managed) use this same body and version header. Their URL and authentication differ.

**3. Read the 200 response.** It is a JSON object describing the batch:

- `type` is `"message_batch"`, and `id` looks like `msgbatch_013Zva2CMHLNnXjNJJKqJ2EF`.
- Five timestamps appear: `created_at`, `expires_at`, `ended_at`, `archived_at` and `cancel_initiated_at`.
- `processing_status` holds a value such as `"in_progress"`.
- `request_counts` tallies `canceled`, `errored`, `expired`, `processing` and `succeeded`.
- `results_url` points to a `.jsonl` file of results and is specified only once processing ends.

**4. Note the results address.** In the example response for the Claude API, it is the batch's path followed by `/results`:

```
https://api.anthropic.com/v1/messages/batches/msgbatch_013Zva2CMHLNnXjNJJKqJ2EF/results
```

Results may be out of request order, so match them by `custom_id`.